No stored token, and an agent that authenticates as itself: that combination describes one way to call an OAuth-protected MCP server from a Claude Managed Agents (beta) session. It suits cases where the call should come from the agent and not from a particular user. The vault credential type providing it is `wag`, which stands for workload authorization grant.